**Q: If I accept the EFS terms on Claude Platform to try things out, can I withdraw later from the portal? And would Enterprise Data Controls be another signature?**

No on both counts. Your company can't reverse the acceptance by itself, so it doesn't work as a trial switch. There's also no second signature: on Claude Platform, a single set of terms applies to Enterprise Frontier Safeguards (EFS), which is in beta, and to Enterprise Data Controls.

Work in this order. First, read up on what getting access changes for your linked organizations. Next, confirm the program requirements. Accept the terms last. The program requirements can take time to meet, so start preparing for them early.